**Service account already exists in our Claude org. Migrating off a workspace key. Do I create its key myself?**

Ask an organization admin to create it. When the replacement for a legacy workspace key is a service account key (a Developer API key that acts as a service account and not as a person), creating it is the admin's step.

Tell the admin which scope you need. Ask for the old key's workspace, unless the integration uses more than one workspace. In that case the key is scoped to the organization, and your Claude API requests must send the `anthropic-workspace-id` header. Agree on the expiration too, because it's chosen at creation and can't be changed afterward.

Once you have the key, deploy it, then disable the workspace key, confirm requests succeed, and delete it.